**Leaf versions and your `axt-verify` release**

The leaf version, stored as the first byte of each leaf entry in the Access Transparency transparency log (beta), identifies the set of fields that the leaf commits to. A log may contain several versions, and you do not have to track which event has which. Your `axt-verify` release, however, must rebuild the newest version the log writes. A release that cannot rebuild a version exits with status `1` and reports, for every event of that version, an inclusion proof that does not reproduce the signed root hash.